**`BetaToolUnionParam` and related types in the Claude Python SDK**

`BetaToolUnionParam` annotates the `tools` list of a Python async tools loop once that loop calls `client.beta.messages.create`. Async tools answer slow calls with `status: "running"` and need the beta call only when combined with a beta feature such as server-side `fallbacks`. The other three types are `BetaMessageParam` for messages, `BetaToolResultBlockParam` for tool results and `BetaContentBlock` for response content. All four come from `anthropic.types.beta`.

```python
from anthropic.types.beta import (
    BetaContentBlock,
    BetaMessageParam,
    BetaToolResultBlockParam,
    BetaToolUnionParam,
)
```